**Q: I saw that Anthropic's changelog mentions curating Claude Code's model list and showing contracted prices. Who is that meant for, and which kinds of accounts does it cover?**

The changelog entry, "Organizations can curate Claude Code's model list and show contracted prices," is filed under the department "IT and admins," and it lists three account types: Team, Enterprise and API. It covers two settings that work at the level of an organization. The first, `modelPicker`, curates the models developers see under `/model` as an ordered, labeled set. The second, the `modelPricing` managed setting, makes `/cost`, the status line and telemetry use the organization's contracted rates instead of list price.